**Q: Background Bash commands ignore `timeout`, don't they? One of mine got stopped after half an hour, and I'd assumed it could run forever.**

They ignored it before version 0.3.285 of the Claude Agent SDK for TypeScript. That release changed the `timeout` on the Bash and PowerShell tools so that it bounds a command started with `run_in_background`. The default is 30 minutes, which matches what you saw, and the maximum is 2 hours. A job that needs more than half an hour needs a larger `timeout`, up to that 2-hour ceiling. To confirm the cause, read the `stopped` task notification: for a stop at the time limit, it says why the command was stopped.